Only a folder of patches came back when a climbing gym asked a freelancer to cut Claude API costs on its route-description writer. The gym's developer cannot tell what was assumed or why those changes were picked.

A Claude API cost-optimization pass ends with two deliverables, and the patches cover just the second one, the changes. The first is the cost profile and plan, which brings together four things:

- the starting assumptions: scope, quality bar and baseline
- the token profile of the workload
- the chosen levers, each with the measured expectation it carries
- the levers deliberately skipped, with reasons, so that the next person does not reopen those decisions

Running `/claude-api cost-optimize` finishes with both parts. The shortlist table in the plan is labeled as ranked by savings ceiling, not application order.